# Troubleshooting Delete a Memory on Amazon Bedrock

These entries cover the beta Delete a Memory endpoint of the Claude API on Amazon Bedrock. It deletes a single memory from the memory store that holds it and is called as `DELETE /anthropic/v1/memory_stores/{memory_store_id}/memories/{memory_id}`.

## The request failed with HTTP 409 and the memory is still there

Check whether the request included the `expected_content_sha256` query parameter. That parameter makes the delete conditional on `content_sha256`, the memory's current content hash. When the hash you sent and the memory's current hash are not the same, the call fails with status 409 and deletes nothing. Decide whether the memory in its current form should still be removed. If so, repeat the request with the current hash, or drop the parameter to delete without the check.

## I can't tell whether the delete succeeded

Look at the status and the body. A completed delete returns 200 with a `BetaManagedAgentsDeletedMemory` object, which is the endpoint's confirmation. Shown with placeholder IDs, it reads:

```json
{
  "id": "id",
  "memory_id": "memory_id",
  "type": "memory_deleted"
}
```

## I deleted the memory, but List Memory Versions still shows its versions

This is the expected behavior and does not mean the delete failed. Removing a memory leaves its versions in place, and the List Memory Versions endpoint goes on returning them while they are retained. The retention clock runs separately for each version: a version is kept for at least the version retention period after the time it was written. That minimum holds unless the memory store itself is deleted.